**Keeping the repo as it is when adding an eval to a Claude app**

A team that wants to measure whether its Claude application works can leave its repository layout alone. If a pytest suite suits the team's stack, the eval can be one; if a standalone Python script or a CLI fits better, either is fine. Telling the team that it must take on an eval framework, reorganize the repo or rewrite its test inputs in a set schema reverses the right direction of fit, since the eval should adapt to the existing code. That mistake is the failure mode known as mandating a format.